# In-House and Solo Setup Compared: `/cold-start-interview` in litigation-legal

The `/cold-start-interview` skill in Anthropic's litigation-legal plugin (part of the claude-for-legal repository) builds a practice profile by interviewing the user, and it asks in-house counsel and solo practitioners different things.

| Topic | In-house path | Solo path |
|---|---|---|
| Risk trigger | The "materiality / reserve trigger" | Statute of limitations (SOL) tracking across the caseload |
| Board memo, reserve memo, outside-counsel directives | Asked | Skipped entirely |
| Privilege conventions | Asked | Asked (marking and review mechanic) |
| Legal hold | Asked | Asked |
| Demand-letter posture | Set per matter | Set per matter |
| Firm-associate path | Not run | Run after Section S3 |

SOL tracking takes the trigger's place because, according to the skill, missing a SOL is the failure mode that ends a solo career. The lawyer is asked for whatever method is real: calendar, case-management software, paper docket or memory.

With the corporate memo questions removed, solo house style consists of client updates (format, tone, cadence), the retainer or engagement agreement template, privilege conventions and legal hold. The hold question stays because preservation matters even for a solo when litigation is anticipated.

Demand letters are left out of solo setup. The solo lawyer is the signer, while tone, marking and timing depend on the specific dispute, so `/litigation-legal:demand-intake` asks about them when it drafts.

A solo user does not finish at Section S3, the office-management questions. The firm-associate path serves both the `firm-associate` and `solo` roles, since solos write briefs, build chronologies and prep depositions as associates do, and the case-theory and seed-brief work applies to them.